The MCP connector is an Anthropic API feature, announced in public beta on May 22, 2025, that lets developers connect Claude to any remote Model Context Protocol (MCP) server without writing client code. To use it, the developer adds a remote MCP server URL to the API request. Anthropic names the servers from Zapier and Asana as examples of remote MCP servers that can be integrated.